A Plugin's `latest_version_id` refers to one of that Plugin's versions, and the Claude Plugins API's List Plugin Versions endpoint (`GET /v1/organizations/plugins/{plugin_id}/versions`) shows which one. Versions are listed newest first, and the first item of the first page is the version that `latest_version_id` refers to. The match applies to the first page only, not to the first item of a later page. The Plugins API serves Claude Enterprise organizations only, excluding those with HIPAA readiness enabled.